**`Model` is the one non-beta alias in the C# tool runner example**

`Model`, used as `Model.ClaudeOpus5_6`, points to `Anthropic.Models.Messages.Model`, a non-beta type, in Anthropic's C# example for the tool runner, the beta Claude SDK helper that executes tool calls. `MessageCreateParams` and `InputSchema` point the other way, to their beta versions in `Anthropic.Models.Beta.Messages`. The file also imports `Anthropic.Helpers.Beta` and `System.Text.Json`.

```csharp
using MessageCreateParams = Anthropic.Models.Beta.Messages.MessageCreateParams;
using InputSchema = Anthropic.Models.Beta.Messages.InputSchema;
using Model = Anthropic.Models.Messages.Model;
```